Before each test of her Claude Code plugin, a freelance developer makes an empty folder by hand, moves her settings aside, and starts a new session there so that her own setup doesn't skew the result. She restores everything afterward.

`claude plugin eval`, in Claude Code v2.1.269 or later, makes the ritual unnecessary. The command runs a plugin against a suite of test cases, and each run gets three temporary things of its own: a home directory, a working directory, and a Claude Code configuration. The agent under test, the Claude session that answers the case's prompt, runs there as a `claude -p` child process with her plugin loaded.

She can leave her folders and settings where they are and run the command. The isolation limits what the agent can reach but isn't a boundary against the plugin's own code, so she should evaluate only plugins she trusts.